**Comparing the components of the MakeBox Telegram Bot MCP plugin**

MakeBox AI's plugin for Claude, MakeBox Telegram Bot MCP, is made up of three parts. One of them, Makebox Telegram, is described by a single job: it connects to tg.makebox.ai. The other two have similar names, telegram-bot-publishing and telegram-publishing-specialist, and their descriptions overlap, so they are easiest to tell apart side by side.

| Aspect | telegram-bot-publishing | telegram-publishing-specialist |
|---|---|---|
| Overall job | Sets up and manages a Telegram bot through MakeBox | Assists with authorized Telegram bot content |
| Workspace | Connects the workspace | Not part of its description |
| Destinations | Inspects allowed destinations | Reviews destinations |
| Drafts | Prepares drafts | Reviews drafts |
| Owner approval | Publishes only after owner approval | Does its review before an owner-approved publication |

The difference lies mainly in the verbs. The description of telegram-bot-publishing runs from setup to publication: it connects, inspects, prepares and publishes. The description of telegram-publishing-specialist centers on assistance and review, and it places that review ahead of publication.

Both components deal with drafts and with destinations, and both tie publication to the owner's approval. In telegram-bot-publishing the condition is worded as "publish only after owner approval." In telegram-publishing-specialist it is worded as "reviewing drafts and destinations before an owner-approved publication."